**Built-in browser in Claude Desktop's Cowork and chat**

The built-in browser in Claude Desktop's Cowork and chat is the same browser as the Code tab's Browser pane, so the browsing managed settings apply to it. Each one restricts more there than in the Code tab:

- With `browserExternalPageTools` set to `"disabled"`, Claude's tools can't open, read, or act on pages in it, including localhost pages. Users can still browse in it themselves.
- With `disableBrowserExternalNavigation` set to `true`, the built-in browser is off for users and Claude, including for localhost pages.